**Collecting mail for many Zoom test users in one inbox**

Each test user created through the Zoom API is given an `email` value, and a developer making several users may want their mail to arrive in a single place. The Zoom plugin for Claude suggests a way to do that in its testing guide: number the addresses after a plus sign, as in `testuser+1@company.com`, `testuser+2@company.com` and so on. These email aliases lead to the same inbox.